**Q: Is Claude Opus 4.5 still a current model? I use it with the effort parameter, and a colleague says it goes away on the same day everywhere.**

Claude Opus 4.5 is deprecated on the platforms that Anthropic operates, so plan a migration if you call it there. It is still listed among the models that support effort on the Claude API, under the ID `claude-opus-4-5-20251101`.

Your colleague is mistaken about a single shared date. Partner-operated platforms decide their own retirement schedules, so check the schedule of the platform you actually use. For Anthropic-operated platforms, Anthropic's model deprecations listing gives the retirement date and the recommended replacement.